**Key rules of `BetaBrowserToolsetConfigs`**

`BetaBrowserToolsetConfigs`, the per-tool configuration object for `browser_toolset_20260801` in the Claude beta Messages API, accepts every member tool of the toolset as a key. Where a member's key is absent, that member's defaults apply. Unknown keys are rejected, since the set of fields is the complete member set of this toolset version.